Privacy law keeps changing after a model has been trained, so effective dates, thresholds and obligations need checking before they are relied on. To point to the areas most likely to have shifted, Anthropic's Privacy Counsel Plugin (privacy-legal, in the claude-for-legal repository on GitHub) includes a watch list that was last verified on 2026-05-10. That list is the Privacy Currency Watch, stored in the plugin at `references/currency-watch.md`.